**Measuring how far a pull request moved after a push**

When an author pushes new commits to a pull request that was already approved, a Claude Approvals policy has to say what still counts. That decision belongs to `reuse`, and a condition there can ask how large the change was since an approval or an earlier answer. The possible ratings are `trivial`, `same_intent`, and `different`. The classifier that supplies them is `claude/diff`, which Anthropic provides, so there is nothing to define in your repository. Team and Enterprise organizations can use Claude Approvals while it is in public beta.